A laundromat-network monitoring startup runs self-hosted Claude Managed Agents on Kubernetes and wants the server to sign in to HashiCorp Vault as its own pod, with no secret file to distribute. Whether that is possible depends on how the server was installed.

The `kubernetes` login method uses the service account token of the server's pod. The server Helm chart gives the server's pods no such token, so the method doesn't work with the chart; use `approle` there. It works only on a Kubernetes install of your own whose server pod has a token:

```yaml
secret_store:
  type: hashicorp_vault
  address: https://vault.internal:8200
  prefix: cma-server/prod/
  kubernetes: { role: cma-server }
```

On the Vault side, bind the Kubernetes role to the server's namespace and service account. Don't bind it to `cma`, which is the namespace of the sandboxes.